**"Fast mode unavailable during evaluation. Please purchase credits."**

Seeing this text after typing `/fast` in Claude Code means the requests bill to a Claude Console organization that is still on the free Evaluation plan. The fix is a credit purchase in the Console billing settings. These are not the usage credits of Claude subscription plans, which Console accounts don't use; fast mode tokens are charged alongside the organization's other API traffic. The underlying requirement is a paid Console organization.